A `text` block reading `[image content not shown]` with `truncated` equal to `true` marks a spot where an image was left out of a transcript. Anthropic's Compliance API inserts placeholders of this kind for images, PDFs, and other binary or structured blocks in local session transcripts. Remote session transcripts simply drop non-text blocks. In neither case can the raw bytes of a file be obtained from the transcript.